**Four mistaken beliefs about Claude's `count_tokens` endpoint**

The Claude API's token counting endpoint estimates a request's input tokens before the request is sent. Since it takes the same structured inputs as message creation, developers sometimes expect it to match message creation in every respect.

**"Counting a prompt warms the cache."** It does not. Prompt caching stores prompt prefixes to reduce cost and latency on repeats, and it operates only during actual message creation. A counting request may contain `cache_control` blocks, yet the estimate is produced with no caching logic.

**"Every count spends part of my message rate limit."** Token counting and message creation are limited separately. Counting calls are not charged against the message creation limits, and created messages are not charged against the counting limit.

**"Any PDF reference that works in the Messages API works here."** Document sources of type `url` and `file` are unsupported and return an `invalid_request_error`. To be counted, a PDF has to be base64-encoded, and it is held to the same PDF requirements as in the Messages API.

**"Each Fable or Mythos release tokenizes text differently."** Claude Fable 5, 5.1 and 5.2 and Claude Mythos 5, 5.1 and 5.2 all use one tokenizer, the component that divides text into tokens, and it is the one that arrived with Claude Opus 4.7. One prompt yields one count across those six models. The gap lies between them and models before Claude Opus 4.7: counts on the six run roughly 30 percent higher, and the precise increase varies with the content.